At a university, a systems administrator is configuring a backend service that will obtain Zoom tokens at the level of the whole account. He wonders which setting identifies the account and where to look it up.

According to the RTMS reference in the partner-built Zoom plugin for Claude, found in the GitHub repository anthropics/knowledge-work-plugins, the variable is `ZOOM_ACCOUNT_ID`. It is required in Server-to-Server (S2S) OAuth mode, and its purpose is account-level RTMS token grants.

The reference points to Zoom Marketplace for the value, specifically the Server-to-Server OAuth app credentials. That is a different location from the OAuth app credentials it gives for `ZOOM_CLIENT_ID` and `ZOOM_CLIENT_SECRET`. The administrator copies the value into his `.env` file:

```
ZOOM_ACCOUNT_ID=your_account_id
```